**I'm writing a parser for the response when listing Claude managed agents. What's at the top level? Is it a bare array?**

It's an object with two fields. The List Agents endpoint (`GET /v1/agents`) in the Claude API's Managed Agents beta returns `data`, which is an array of `BetaManagedAgentsAgent` objects, one per agent. It also returns `next_page`, an optional string or null that serves as the cursor for the following page of results.

The cursor is opaque, meaning you hand it back to the API as you received it and don't interpret its contents. When there are no more results, `next_page` is null, so your parser has to accept null as well as a string for that field.